**Troubleshooting: spec.md keeps changing after build starts**

*Applies to:* teams running the requirements and design play of Claude Academy's AI-native SDLC playbook, in which Claude writes spec.md (requirements and design) from an approved intent.md, constrained by the organization's policy skills.

*Confirm the symptom.* Requirements rework after build starts is the play's lagging indicator. Open the Git log, find the first plan.md commit for the change, and count the spec.md commits dated after it.

*Check 1: Were the flagged concerns handled first?* They are the points an analyst would have escalated. The product owner is expected to resolve every one with its policy owner before engineering sees the spec.

*Check 2: Does the spec contain the parts of the playbook's example?* That spec.md opens with a header giving the intent.md it came from, its status and the skills applied. It continues with Requirements, Design, how each constraint in the intent is met, open questions from the intent, and areas of concern. Requirements carry numbers such as R1 and R2 so the plan and the review can refer to them, and every concern names an owner.

*Check 3: Were policy conflicts stated openly?* The example, a claims status feature for an insurer's portal, records a conflict between two skills like this:

```markdown
2. The portal-ux skill says every status shows a date. The brand-voice skill says
   never to state a payment date as a commitment. I cannot satisfy both as written.
   Proposed label: "Estimated date". Owner: compliance.
```

The entry names both rules, admits they cannot both be met as written, proposes a label and assigns an owner. The product owner takes it to compliance before handing the spec to engineering.